The Zoom plugin for Claude, partner-built and published in Anthropic's knowledge-work-plugins repository, has a WebSockets troubleshooting guide that recommends three fixes for disconnects and reconnect loops. First, refresh the access token proactively and reconnect with the new token, since tokens typically expire after about 1 hour. Second, implement exponential backoff with jitter, meaning retry waits that grow longer and include some random variation. Third, keep only one active connection per Zoom WebSockets subscription, because a new connection may close the previous one.